Legacy Claude artifacts, made in a chat, show "Publish" on Free, Pro, Max, and Ultra plans or "Share & copy link" on Team and Enterprise plans instead of "Share." Clicking "Publish" gives you a public link to copy and send, and adds the artifact to Artifacts (claude.ai/artifacts) so you can find it outside the original chat. On Team and Enterprise plans, open the chat artifact, click "Share," then click "Share & copy link." Viewers of a shared chat artifact also get access to that chat's attachments and files, so check for sensitive documents first.